**Design note: an activity panel and stop button for a Claude Agent SDK (TypeScript) host**

The panel shows what a session is doing, including background tasks and subagents, which are agents started through the Agent tool. Four SDK behaviors shape the design.

*What counts as activity.* Housekeeping tasks should not light the busy indicator. Version 0.3.247 added an optional `ambient` flag to `task_started`, `task_notification` and `background_tasks_changed` task entries so that hosts can exclude such tasks. The panel filters on the flag in all three places, and since the flag is optional, entries without it are shown normally.

*Signs of life from subagents.* Version 0.3.257 changed Agent tool calls to emit the periodic `tool_progress` heartbeat, marked `heartbeat: true`, as other long tools do. The panel uses it to keep a subagent's row alive. Heartbeat frames never clear a `subagent_retry` indicator, so a row that shows a retry keeps showing it when a heartbeat arrives.

*Recovery after a reconnect.* Version 0.3.239 made a repeated `initialize` on a running process be followed by a `background_tasks_changed` snapshot of the live background tasks. The panel rebuilds its task list from that snapshot, which shows work that is still running.

*What the stop button stops.* The button calls `interrupt()`. Without further configuration, background agents and workflows stop along with the current turn. Version 0.3.246 added the `perTaskStopAffordance` option: when it is set, `interrupt()` aborts only the current turn and keeps background agents and workflows running. We set it, because users expect long background work to survive a stopped reply. The option does not help for one-shot string prompts, where background agents and workflows still stop.